While reading the README for Anthropic's Enterprise Search plugin, an office manager called Ines keeps seeing words with two tildes in front of them. She is unsure whether they are typos or something that she has to fill in.

They are placeholders. The README refers to categories of tool with labels such as `~~chat`, `~~email` and `~~cloud storage`. One of its example workflows shows them in use:

```
~~chat → channels you're in, DMs, mentions
~~email → inbox activity
~~cloud storage → docs shared with you or modified
```

Here `~~chat` stands for the chat category, which covers messages, threads, channels and DMs. For anyone who meets an unfamiliar placeholder, or who needs to check which tools are connected, the README points to the plugin's `CONNECTORS.md` file. Ines should open that file for both questions.